A wedding florist has heard that short pages get ignored online. Her delivery page is about 200 words and already says everything a couple needs to know, yet she is considering stretching it with paragraphs about the history of bouquets.

The content rewrite guide in the seo-ai-visibility skill, from Anthropic's small-business plugin, sets no target word count. Its instruction is: "Write until the question is answered, then stop." The guide says thin pages fail because they do not answer anything, not because they are short. It also says that padding a 200-word page to 1,200 words with filler makes it worse for both readers and machines.

The florist's check is whether the page answers the delivery question. If something is unanswered, she adds it; if nothing is, the page stays at its current length.